The planner-and-orchestrator role, in which one model directs other models that carry out parts of a task, worked well for early testers of Claude Fable 5.2. Handing work to subagents can finish it faster when the pieces run well in parallel. The tradeoff is spending: subagents can make up a large part of what a session costs. Developers should find out which model their subagents run on by default.